**I've worked with a few MCP servers. For Meltwater's, my guess is that the listening tools only read searches and can't change them. Which ones are there?**

That guess doesn't match the tool names, which include create, update and delete operations. The Meltwater MCP server's listing on the Claude marketplace shows six tools with the `listening_` prefix:

- `listening_create_search`
- `listening_delete_search`
- `listening_get_search`
- `listening_list_filter_sets`
- `listening_list_searches`
- `listening_update_search`

Five of the six names refer to searches, and one refers to filter sets. Managing saved searches through natural language is among the capabilities that the listing describes for the server, which requires an active Meltwater subscription.